"Will this leak into the other buildings?" The question came from a property manager after a developer proposed different instructions for one tenant's unusual repair request. The apartment-maintenance assistant uses a single agent for every building, and the team's habit was to edit it and revert quickly.

No revert is needed with Claude Managed Agents (beta). A session is one instance of an agent within an environment, and creating it with `agent` set to an object of `type: "agent_with_overrides"` changes settings such as `system`, `model` or `tools` for that session alone. The agent resource is not modified, and no new agent version is created, so its version history stays as it was. Other sessions that reference the same agent are unaffected. A later session that needs the same changes has to send them in its own create request.